**Following an agent from creation to deletion**

Creating, archiving and deleting an agent on the API platform are separate events in Anthropic's Compliance API. Because each one names the agent in the same field, `agent_id` (for example `agent_01HX...`), records about a single agent can be matched across the results of `GET /v1/compliance/activities`. A new agent is reported as `platform_agent_created`, an archived one as `platform_agent_archived`, and a deleted one as `platform_agent_deleted`.